Marcus is an Owner of his company's Claude Enterprise organization. A QA engineer sends him a screenshot reading `Claude Code access has not been granted for this account. Contact your administrator.` and asks what he can do about it.

The message appears when a member's role is Custom and no custom role assigned to that member's groups grants Claude Code. As an Owner, Marcus manages roles in the organization's role settings at claude.ai/admin-settings/roles, and either of two changes fixes it. He can assign a custom role that grants Claude Code access to one of the engineer's groups. Alternatively, he can change her role from Custom to a standard role such as User.

One step remains for the engineer after Marcus makes the change. She runs this command and logs in again:

```bash
claude
```